**We're moving our Claude Opus 4.7 calls to Amazon Bedrock. I assume `claude-opus-4-7` works there unchanged?**

No, Amazon Bedrock uses prefixed model IDs for Claude Opus 4.7, and there are two of them depending on how you connect:

| Platform | Model ID |
| :---- | :---- |
| Amazon Bedrock | `anthropic.claude-opus-4-7` |
| Amazon Bedrock (bedrock-runtime) | `global.anthropic.claude-opus-4-7` |

The plain `claude-opus-4-7` ID belongs to the Claude API and several other platforms. One of them is Claude Platform on AWS, which is listed separately from Amazon Bedrock despite the AWS name. Check which of these you are actually using, then set the matching ID in your configuration.